**Q: So I get that I can customize how the Claude Code Security Reviewer Action weeds out bogus findings, but what kinds of things do people usually change?**

The action's documentation names four common customizations for false positive filtering instructions, the criteria supplied through the `false-positive-filtering-instructions` input to screen out findings that are not real vulnerabilities. Technology-specific exclusions remove findings that don't apply to your tech stack. Infrastructure assumptions document the security controls you have at the infrastructure level. Compliance requirements adjust the criteria based on your compliance needs. Development practices make the instructions reflect your team's security practices and tooling. All four are written into a plain-text file, such as `.github/false-positive-filtering.txt`, that your workflow references.